When several agents have deployments and only one agent is of interest, the Claude API can narrow the list itself. In the Managed Agents beta, a call to `GET /v1/deployments` accepts the agent's ID in the query string and returns just that agent's deployments. The filter is optional and takes a string. Its name is `agent_id`.

```
GET /v1/deployments?agent_id=agent_011CZkYpogX7uDKUyvBTophP
```